**Trace headers and spans are separate switches in the Anthropic SDK**

Emitting OpenTelemetry spans and sending trace context and baggage headers with each request are two different behaviors of the Anthropic SDK, and the second can stop while the first continues. That suits an application whose instrumented HTTP client already attaches the headers. The setting is `propagation`, which starts out on. Disable it with the variable `ANTHROPIC_OPEN_TELEMETRY_PROPAGATION=false` or in code (Rust: `OpenTelemetry::propagation()`; Go: `option.WithOpenTelemetryPropagation()`). The C# SDK is the only one without it.